**Litmus MCP as a bridge for Claude Desktop**

The Litmus MCP extension, listed on the Claude marketplace, acts as a bridge between two pieces of software. On one side is Claude Desktop, and on the other is a Litmus MCP Server, through which Claude connects to Litmus Edge industrial devices. The user runs that server on their own network. For the server itself, the listing points to a GitHub repository: https://github.com/litmusautomation/litmus-mcp-server.